**Arguments and result of `client.beta.environments.create` in Ruby**

`client.beta.environments.create` takes a `name` and a `config` hash and returns a Claude Managed Agents environment whose `id` carries the `env_` prefix. In the call below, `type: "cloud"` selects a cloud environment, and the nested `networking` hash sets `type: "limited"` with `allow_package_managers` and `allow_mcp_servers` both true.

```ruby
environment = client.beta.environments.create(
  name: "my-dev-env",
  config: {
    type: "cloud",
    networking: {type: "limited", allow_package_managers: true, allow_mcp_servers: true}
  }
)
puts "Environment ID: #{environment.id}" # env_...
```